# A pairing session: tagging support tickets with the Claude Ruby SDK

*Two developers are adding structured outputs, which hold Claude's reply to a JSON schema, to a Ruby ticket tagger that calls `claude-opus-5-6`.*

**Ines:** Our schema is generated by code, so I have no Ruby type for it. Which helper class do I wrap it in?

**Theo:** None. `client.messages.create` takes `output_config:` as hashes inside hashes, right beside `model:`, `max_tokens:` and `messages:`.

```ruby
client = Anthropic::Client.new

response = client.messages.create(
  model: Anthropic::Model::CLAUDE_OPUS_5_6,
  max_tokens: 1024,
  messages: [
    { role: "user", content: "Tag this ticket: My invoice shows the wrong total." }
  ],
  output_config: {
    format: {
      type: "json_schema",
      schema: {
        type: "object",
        properties: {
          category: { type: "string" },
          urgent: { type: "boolean" }
        },
        required: ["category", "urgent"],
        additionalProperties: false
      }
    }
  }
)
```

**Ines:** I see `type` at two levels.

**Theo:** The outer one, `"json_schema"`, belongs to the format, and in Ruby you type it yourself. Our PHP service calls `JSONOutputFormat::with(schema: ...)` with only the schema, and `JsonOutputFormat::new(...)` in Rust works that way too. The inner `type: "object"` is part of the schema.

**Ines:** `additionalProperties` looks odd next to `max_tokens`. Should I rename it?

**Theo:** Leave it. Snake_case applies to the request parameters. That key is a JSON Schema keyword and keeps its camelCase form, set to `false` on every object.

**Ines:** And the tags come back where?

**Theo:** As JSON text in a content block. Find the block whose type is `:text` and parse it:

```ruby
text = response.content.find { it.type == :text }.text
tags = JSON.parse(text)
p tags["urgent"]
```

**Ines:** A string key, although I wrote symbols in the schema.

**Theo:** Yes, `JSON.parse(text)` gives you a hash keyed by strings.